**New to this: I called a list endpoint on the Claude API and only got some of my items back. Where are the rest?**

They are on later pages. Claude API list endpoints return one page of results per response, in a `data` array. Many of them use cursor pagination, where a cursor is an opaque value from a previous response that you pass back unchanged:

1. Set the `limit` query parameter to the maximum number of items you want per page.
2. Read the `next_page` field in the response.
3. Send that value as the `page` query parameter of the next request.
4. Stop when `next_page` is `null`, which means that no results remain.

`page` takes a cursor, not a page number. Some endpoints, such as the Models API, use `after_id` and `before_id` instead.